**My MCP server got `{"action": "accept"}` back from a URL-mode elicitation with no `content`. Did the client drop the data?**

Nothing was dropped. In the Model Context Protocol (MCP) 2026-07-28 schema, the client answers an `elicitation/create` request with an `ElicitResult`. Its `content` field holds submitted form data matching the requested schema, and it is present only when two conditions hold: `action` is `"accept"` and the mode was `"form"`. An accepted form looks like this:

```json
{ "action": "accept", "content": { "name": "octocat" } }
```

For out-of-band mode responses, `content` is omitted, so an accepted URL-mode elicitation returns just:

```json
{ "action": "accept" }
```

Results with `"decline"` or `"cancel"` carry no `content` either, so your server should read the field only after an accepted form.